**New here. The tool list in `agent.yaml` is the only thing limiting what the Sentry autofix agent's credential can do, isn't it?**

It isn't. The Sentry autofix quickstart for Claude Managed Agents adds a second bound at login. `SCOPES` in `src/sentry-login.ts` lists the OAuth permissions the quickstart asks for, and it is narrower than what the Sentry MCP server advertises. If the issued token reports more than that list, the script refuses it.

The quickstart's `CLAUDE.md` explains the need for two limits: the tool allow-list in `agent.yaml` can drift in the Console. With the scopes restricted separately, the allow-list is not the only bound on what the credential can do.